**Troubleshooting: a program toolkit from Claude looks disappointing**

These entries apply when Claude has built a program design toolkit, meaning a multi-sheet Excel planning workbook, in a chat.

**Symptom: the workbook looks plain.**
Check where you are viewing it. The preview in the chat displays only the basic structure. Advanced formulas, conditional formatting with color scales, data validation dropdowns, frozen header rows and professional typography do not appear there. Open the Excel file itself before judging the result.

**Symptom: the opened file does not have the look you wanted.**
Reread your prompt to see whether it mentioned design. A request can state the quality expected: consulting-grade premium formatting, advanced Excel features, and a professional color scheme that stays away from Excel's default colors.

**Symptom: the content reads as abstract.**
For a tech workforce program, a generic label such as "training program" gives Claude little to work with. Describe the real model instead, for instance 20-week virtual instruction + paid corporate internships + industry certifications. Add employer partnership commitments, the wraparound services provided and realistic outcome targets. That detail yields frameworks grounded in how the program will be implemented.

**Symptom: most sheets are fine, but a few parts are weak.**
Treat the first version as a draft and refine individual elements over several rounds of feedback. Narrow requests like these suit the job:

- "Make the logic model more visual with icons"
- "Tighten the resource budget categories"
- "Create dropdown filters on the evaluation framework"